Two metrics suit embeddings from Voyage AI's `voyage-2` model when they are stored in Pinecone: cosine and dotproduct. The choice matters because a Pinecone index needs a metric that is compatible with its embedding model, just as it needs that model's dimensionality. For the knowledge base behind its Claude agent, the Claude Cookbook's March 14, 2024 Python tutorial on RAG (retrieval-augmented generation) agents with LangChain v1 went with the second option. Using pinecone-client 3.1.0, it passes `metric="dotproduct"` to the client's `create_index` method.